**Can I put the Zoom Video SDK key and secret in my iOS app and have the app create its own join token?**

Not according to the Video SDK iOS preflight runbook in the partner-built Zoom plugin from Anthropic's knowledge-work-plugins repository. Its credentials check says the Video SDK app credentials, the SDK Key and Secret, are stored server-side, and that the session JWT token is generated by the backend. The iOS app obtains that token from the backend instead of producing it locally. The same check lists a third requirement: the session fields must be resolved before the app joins. Those fields are `sessionName`, `userName` and the role type.